**Q: My alert fired on `org_domain_sso_routing_updated`, but the before and after look identical. Is this a bug? I assumed it only fires on real changes.**

It isn't a bug. The Claude Compliance API records `org_domain_sso_routing_updated` when a verified domain's single sign-on (SSO) routing is saved or changed. The record lists the identity provider connections that the domain's users sign in through, before and after, and the two lists are the same when a save changed nothing. Compare them before raising an alert.

A related type, `org_domain_sso_enforcement_updated`, covers a different matter: a verified domain's single sign-on requirement changed, per surface. Both types are available through `activity_types[]` on `GET /v1/compliance/activities`.